Consider a service that spreads across subdomains, and another where Claude should touch only certain paths. In a Claude Tag Bundle, the first case needs a domain entry (host allow or block rule) with a wildcard host, and the second needs path patterns. These settings sit in the entry's `match` object under `hosts` and `path_patterns`, next to `condition`, `methods`, and `ports`. Only Claude Enterprise organizations have the beta Claude Tag API for setting them.